Accuracy on a Claude-powered plant-care chatbot rose between two test runs, and the founder asks what was done. The engineer's reasons live only in a chat thread from last week.

In an eval built with the claude-api skill (`/claude-api build-eval`), that explanation belongs in `change.md`, placed in each non-baseline variant directory such as `v1`. A variant is one tested version of the app. The file states what changed and why, and the report uses its first non-heading line as the variant's one-line description:

```markdown
# v1
Ask about light conditions before giving watering advice.

Baseline answers assumed full sun for indoor plants.
```

The description here is the sentence about light conditions, since the heading is skipped. Without `change.md`, the report's Harness Changes panel has no rationale, and the founder sees a metric move with no indication of the cause.